**For `list_tabs` in Claude's browser use tool, I was going to format the open tabs as a nice text list. What format works best?**

Don't send text at all. In `browser_toolset_20260801`, a successful `list_tabs` returns exactly one `browser_state` content block, with no text and no image. The same rule covers `new_tab`, `switch_tab`, and `close_tab`. The block is how your application reports which tabs exist:

```json
{
  "type": "browser_state",
  "tabs": [
    {
      "tab_id": "tab-1",
      "title": "Documentation",
      "url": "https://example.com/docs",
      "active": true
    },
    { "tab_id": "tab-2", "title": "Pricing", "url": "https://example.com/pricing" }
  ]
}
```

Claude never receives that block directly. The API renders the text that Claude reads from it. `tabs` is the full inventory after the call, and when it isn't empty, exactly one entry carries `"active": true`.